**Adding staging without widening production access**

A travel-booking assistant already calls the Claude API from its production AWS workload using signed identity tokens. Staging and development copies are coming, and the quickest edit would be shortening the existing match pattern and adding a `*` until it covers all three.

With Workload Identity Federation on AWS, each environment should get its own federation rule instead. A rule states which tokens qualify and which Anthropic service account they map to. The developer leaves the production rule unchanged and creates one rule for staging and another for development.

Each rule's `match` block should be as narrow as the use case permits. For an IAM role, `subject_prefix` is the full `arn:aws:iam::<account>:role/<role-name>` with no trailing `*`. For an EKS pod, it's the exact `system:serviceaccount:<namespace>:<name>` value. A single prefix such as `arn:aws:iam::123456789012:role/*` would have matched every role in the account.